Calling Claude on Amazon Bedrock's Messages-API endpoint from PHP, with AWS credentials held in the environment, takes one extra dependency and one specific class. Run `composer require aws/aws-sdk-php` so that the credentials can be read. Then pass a region such as `us-east-1` as `awsRegion` to the Anthropic PHP SDK's Bedrock client, which is named `MantleClient`:

```php
use Anthropic\Bedrock\MantleClient;

$client = new MantleClient(awsRegion: 'us-east-1');
```